**HTTP 401 Unauthorized at the start of MCP authorization discovery**

`HTTP 401 Unauthorized` is the first reply that an MCP client receives in the example authorization discovery flow of the Model Context Protocol (MCP) specification, version 2026-07-28. The client opens by sending an MCP request with no token, and the MCP server answers with this status. A `WWW-Authenticate` header may accompany the 401, but its presence is not guaranteed, so a client has to handle the response both with and without that header.